**Q: We use Claude to hunt for defects and want to trim the bill. Safe to drop effort to `low`?**

It depends heavily on which model you run. Anthropic tested this on an internal defect-search benchmark, with 10 runs per setting.

Claude Opus 5.5 at `low` cost about a fifth of what it cost at `medium`, but its score fell by 34 points. Claude Fable 5.2 held up much better: at `low` it scored 4.3 points below `high`, for 37% less.

The comparison levels differ, `medium` for Opus 5.5 and `high` for Fable 5.2, and each is that model's default on the Messages API. Run two or three effort levels on a sample of your own defect-search traffic before lowering the setting.